**Q: My Claude calendar bot has a `create_calendar_event` tool, but it can't see what's already booked. How do I let it look before scheduling?**

Give it a second tool. The `tools` array in a Claude API request can hold several definitions, each with a `name`, a `description` and an `input_schema` (a JSON Schema for the arguments). Placing a listing tool beside the existing one lets Claude check the day and then create an event that avoids conflicts. In Python:

```python
tools.append({
    "name": "list_calendar_events",
    "description": "List all calendar events on a given date.",
    "input_schema": {
        "type": "object",
        "properties": {
            "date": {"type": "string", "format": "date"},
        },
        "required": ["date"],
    },
})
```

Your code must also execute the new tool when Claude requests it and return the events it finds.